Nobody at a winery's web shop had touched the tasting-note generator for weeks, and its requests never set any sampling options. Before reprinting a batch of shelf cards in June 2025, the developer wanted to run with exactly the settings used for the March batch.

One default had moved in between. On May 22, 2025, Anthropic changed the default value of `top_p`, the nucleus sampling parameter in the Messages API, from 0.999 to 0.99 for all models. The stated aim was to increase answer quality and decrease tool errors. Any request that omitted `top_p` picked up 0.99 from then on. Reverting took one explicit field in the request:

```json
"top_p": 0.999
```

Leaving the field out kept the newer 0.99 default, which the developer could choose for new cards.